A maintainer of an open-source OpenUI5 app has two tickets waiting. One concerns tangled dependencies between modules, and the other asks for the app's manifest and component to be brought up to date. He wants to know which commands match which ticket. In UI5 Modernization, a plugin on the claude.com marketplace for SAPUI5 and OpenUI5 applications, each ticket maps to a pair of fix skills.

Module dependency resolution is handled by:

```
/fix-cyclic-deps
/fix-pseudo-modules
```

Manifest and component modernization is handled by:

```
/fix-manifest-json
/fix-component-async
```

These four are among the plugin's 19 specialized skills, which target specific UI5 linter rule categories and use the UI5 linter for both detection and verification. He can invoke the pair that he needs without launching the full five-phase workflow.